**`${CLAUDE_PLUGIN_ROOT}` for plugin-internal paths**

`${CLAUDE_PLUGIN_ROOT}`, which resolves to a Claude Code plugin's absolute directory path, should always be used when a plugin command points to a file inside the plugin, according to the best practices in the plugin-dev plugin's command-development reference. A path beginning with `./` is marked as bad there, since it is taken relative to the current directory and not the plugin.

```markdown
# Good
@${CLAUDE_PLUGIN_ROOT}/templates/foo.md

# Bad
@./templates/foo.md  # Relative to current directory, not plugin
```